**Beginner question: after Claude refuses and I switch models, should I rebuild the list of betas to suit the new model?**

Not if you want the fallback credit (beta), which saves you from paying to cache the conversation twice. The retry has to send the same betas as the refused request, and a change of model is no reason to add or drop one. A differing beta is reported as `body_mismatch`.

The `fallback-credit` and `server-side-fallback` betas are exempt. For example, the first request can send `server-side-fallback-2026-06-01` and the retry `fallback-credit-2026-07-01`. The retry still needs one beta from those two families. Claude Models on Google Cloud (Google managed) and Amazon Bedrock return a 400 error for `server-side-fallback-2026-07-01`.

`fast-mode-2026-02-01` and `thinking-binding-controls-2026-08-01` also have exemptions, which depend on the platform.